**A cloud-SDK sidecar already writes an OIDC token to disk for us. How do I make the MCP tunnel's setup step use it?**

By default, Anthropic's Helm chart for MCP tunnels (research preview on Claude Platform) projects a Kubernetes ServiceAccount token for the setup component, which authenticates through Workload Identity Federation. To substitute a token from another identity provider:

1. Mount the token with `setup.extraVolumes` and `setup.extraVolumeMounts`.
2. Set `api.wif.tokenFile` to the mount path.

The chart then sets the environment variable `ANTHROPIC_IDENTITY_TOKEN_FILE` to that path, and the setup component reads its token from there. The same two steps work for a token from SPIFFE or Vault.